**How session runtime treats waiting**

Session runtime is a cost that accrues in Claude Managed Agents (beta) whenever a session's status is `running`. With async tools, which let the agent make tool calls from scripts while it keeps working, the status decides whether a wait counts. Time in which the agent does nothing but wait for a script, or for a call that the server runs, is included. A call that waits on your client accrues no runtime once nothing else runs and the session is idle.